**Q: Adalat AI and Claude: one use case or several?**

Two. Anthropic's case study says Adalat AI, a legal-tech nonprofit in India, turned to Claude on two fronts. The first is internal, where the organization uses Claude Code to accelerate its engineering work. The second faces the public: the Claude API powers a national WhatsApp helpline that puts court case information directly into the hands of litigants, the people whose cases are before the courts. The case study's own heading sums up the split as "Claude Code for engineering speed, Claude's API for accessible justice." Adalat AI's engineers are the users of the first, and anyone in India with a court case can use the second.